A designer at a print shop compares a customer's screen with what the support agent sees during a shared browsing session. The product photos look softer on the agent's side, the layout differs, and a brand typeface hosted on another domain is missing.

Each difference matches a known rendering limit of the Zoom Cobrowse SDK, as listed by the `zoom-cobrowse-sdk` skill in the partner-built Zoom plugin (anthropics/knowledge-work-plugins). High-resolution images may be compressed, which fits the softer photos. Different screen sizes may cause CSS media query differences, which fits the changed layout. Cross-origin images and cross-origin fonts may not render because of CORS restrictions, the browser rules on loading resources from another origin, which fits the missing typeface.

These effects are stated as possibilities, so they may show up on some pages and not on others.